**Extra header fields that seem to do nothing**

Copying a habit from her blog setup, Amara added `owner` and `priority` lines to the top of her team's rule files, hoping important instructions would carry more weight. Nothing changed and no warning appeared.

Claude Code reads exactly one frontmatter field from a rule in `.claude/rules/`: `paths`. Frontmatter is the YAML block between `---` markers at the start of the file. Any other field in it is ignored without an error. Claude won't see those lines as part of the loaded rule either, because Claude Code removes the frontmatter before the rule enters context. Whatever Amara wants Claude to know belongs in the body below the markers.

The `paths` field is optional and holds glob patterns that scope the rule to matching files. It accepts a YAML list or a comma-separated string:

```markdown
---
paths: "lib/**/*.ts, tests/**/*.test.ts"
---
```